Tomás maintains a small HTTP wrapper for a consultancy whose clients reach Claude in three ways: directly, through AWS and through Google Cloud. He is adding a call that fetches the history of scheduled and manual agent runs, and he wonders whether each platform needs its own version and beta headers.

One pair covers all three. For List Deployment Runs (`GET /v1/deployment_runs`), a beta endpoint for Managed Agents, requests on the Claude API, on Claude Platform on AWS and on Google Cloud (Anthropic managed) carry the same two headers:

```bash
-H 'anthropic-version: 2026-10-21' \
-H 'anthropic-beta: managed-agents-2026-04-01'
```

Tomás can define these once as shared constants. The URL and the authentication method differ by platform: a bearer API key on the Claude API, SigV4 signing on AWS, and a Google access token on Google Cloud.